Anthropic can better understand usage patterns when an integration identifies itself in its requests. A developer building a tool on the Usage and Cost Analytics API, the beta API for an organization's historical Claude token usage and cost, can do so with a value such as `YourApp/1.0.0 (https://yourapp.com)`. That string goes in the `User-Agent` header.